**From puzzling behavior to a settings audit**

Claude responds in one Slack channel in a way that the team can't account for. Elsewhere, an admin has to locate every attachment of access to a sensitive system, while another owes a report on Claude's configuration across all channels. Each of these jobs calls for the same activity: an audit of Claude Tag settings through the Claude Tag API, which Claude Enterprise organizations alone can use during its beta.